**`page` and `next_page` on List Bundle Targets**

`page` is an optional query parameter of the beta List Bundle Targets endpoint for Claude Tag in the Claude API. It takes an opaque cursor string, copied from the `next_page` field of a previous response. On the last page, `next_page` is null. Here `$NEXT_PAGE` holds the cursor from an earlier call:

```bash
curl "https://api.anthropic.com/v1/organizations/claude_tag/bundles/$BUNDLE_ID/targets?page=$NEXT_PAGE" \
    -H 'anthropic-version: 2026-10-21' \
    -H 'anthropic-beta: experimental-claude-tag-2026-10-21' \
    -H "Authorization: Bearer $ANTHROPIC_API_KEY"
```